**Receiving Zoom SDK callbacks on Windows**

For Zoom SDK callbacks like `onAuthenticationReturn`, a Windows app has to keep processing Windows messages during its wait. The Zoom plugin in Anthropic's `knowledge-work-plugins` repository flags the step in its authentication guide with the words "Process Windows messages (CRITICAL!)" and places it between the `SDKAuth` call and the arrival of the result. The work is done on a `MSG msg` variable by a message loop built from `PeekMessage`, `TranslateMessage` and `DispatchMessage`:

```cpp
while (PeekMessage(&msg, NULL, 0, 0, PM_REMOVE)) { TranslateMessage(&msg); DispatchMessage(&msg); }
```